**Decision guide: choosing a partner platform for Claude traces when evaluation matters**

One use of OpenTelemetry tracing on the Claude API is building evals from real traffic. OpenTelemetry (OTel) is a vendor-neutral standard for recording requests as traces, and Claude traces cover Messages API requests, tool uses, and Managed Agents sessions. Several of Anthropic's partner platforms put evaluation or agents at the center of their descriptions. These questions sort them.

*Do you want observability and evaluation in one product?* Arize AI is a unified observability and evaluation platform for AI. Databricks is described as a unified AI control plane for observability and evaluation.

*Is open source a preference?* Langfuse is an open-source platform for agent observability and evaluation.

*Is the work focused on agents?* Braintrust is an active observability platform for agents, and LangSmith is an agent engineering platform.

*Do you want governance alongside the traces?* Snowflake is an agentic control plane that has observability and governance built in.

| Priority | Partner platforms to look at |
| --- | --- |
| Observability plus evaluation | Arize AI, Databricks, Langfuse |
| Open source | Langfuse |
| Agent-centered tooling | Braintrust, LangSmith, Langfuse |
| Control plane | Databricks, Snowflake |
| Built-in governance | Snowflake |

All six can receive Claude OpenTelemetry traces. The descriptions above are short positioning statements, so they narrow the field without comparing features. Each partner publishes its own integration guide, which is the place to look for platform-specific setup steps.